**Ports 8443 and 8081 on the Agent Proxy VM**

With the standard `agent-proxy.service` systemd unit, Claude Code's self-hosted Agent Proxy (public beta) accepts runner connections on port 8443 and answers health checks at 127.0.0.1 on port 8081. A readiness check on the VM uses the second address:

```bash
curl http://127.0.0.1:8081/readyz
```

The values come from two settings in the unit: `SELF_HOSTED_AGENT_PROXY_LISTEN_ADDR=:8443` for the listener and `SELF_HOSTED_AGENT_PROXY_HEALTH_ADDR=127.0.0.1:8081` for health. An installation that uses another port or other file paths edits the unit to match.